**Prompt injection in Claude Code: the README example**

Prompt injection is the influence that processed content, such as a file, has on an agent's behavior. In Claude Code, a repository's README can be the carrier. If that README contains unusual instructions, Claude Code might incorporate them into its actions in ways the operator didn't anticipate. The risk exists because Claude Code generates its actions from context and goals, and the files it processes can shape that behavior.